`session.usage`, one of the events in Claude Managed Agents, captures how much a session has consumed up to that moment. Its figures are cumulative across the session. The payload holds token totals, `list_cost` for the tracked list cost, `active_seconds` for the active time on which runtime cost is priced, and `server_tool_use` counts for web search and web fetch requests. If the session has a budget, meaning a spending cap, the event repeats it under `budget`. That echo is present only when a budget is set.